**`/analytics/usage` and `/analytics/cost` as successors to four Claude Enterprise reports**

`/analytics/usage` and `/analytics/cost` make up the Usage and Cost Analytics API, which is in beta. The first reports token and request counts, and the second reports cost in USD. For Claude Enterprise organizations, the pair is the newer alternative to four report endpoints of the Claude Enterprise Analytics API: `usage_report`, `cost_report`, `user_usage_report` and `user_cost_report`. All six sit under `/v1/organizations/analytics/`. The four reports are classed as legacy but are still supported, so adopting the two newer endpoints is a choice and not a repair.